**What tools come with the NPI Registry connector for Claude?**

There are three core tools, each working with the National Provider Identifier (NPI), the 10-digit number for US healthcare providers:

- `npi_validate` checks an NPI number's format and Luhn check digit locally.
- `npi_lookup` retrieves a complete provider record by NPI number.
- `npi_search` discovers providers through flexible queries on name, organization, location and specialty.

If you already hold a number, `npi_validate` and `npi_lookup` apply. When you know only a name, place or specialty, `npi_search` is the tool for the job. A record returned by these tools is not proof of a license. Confirm that a license is active with the state licensing board.